**Can I give my tools whatever names I like when passing them to the Managed Agents session tool runner in Go? And what type does the option expect?**

The names aren't free: each tool must be named exactly as it is named on the agent. As for the type, the `Tools` field of `anthropic.SessionToolRunnerOptions` takes a `[]anthropic.BetaTool`, and you build each element with `toolrunner.NewBetaToolFromJSONSchema` from the Anthropic Go SDK.

```go
opts := anthropic.SessionToolRunnerOptions{
    // runTests: from toolrunner.NewBetaToolFromJSONSchema, named as on the agent
    Tools: []anthropic.BetaTool{runTests},
}
runner := client.Beta.Sessions.Events.NewToolRunner(runCtx, session.ID, opts)
defer runner.Close()
```

With that in place, the runner executes the Claude Managed Agents session's allowed custom tool calls and sends the results. Use the latest SDK version, as an older runner can run a call that was denied.